"I want my money back," a shopper types, and nothing more. The support lead reviewing the chat wonders why a request this short is hard for an automated assistant.

Anthropic's October 5, 2026 profile of Cresta, a company whose platform powers AI agents for customer experience, explains that such agents must understand the context embedded across a wide range of interactions. It gives three examples: a customer asks for a refund without saying which purchase they mean, reports a billing problem and a login issue in the same message, or requests a refund after the return window has closed. The message alone doesn't hold the answer. To respond correctly, the agent may need to check what the customer bought, the refund policy, the customer's account history, or the payment status.